**I'm forecasting spend for an agent on Claude Mythos 5.2. Since the API doesn't charge for thinking blocks that it drops, can I book `drop_block` as zero cost, or even a small saving?**

I wouldn't. You're right about the first half: when a replayed `thinking` block no longer matches its conversation and you've opted into `drop_block`, the Claude API doesn't bill the dropped block. The cost shows up on the other side of the ledger. Claude Mythos 5.2 can't read reasoning that was dropped, so it has to work that reasoning out again, and output tokens can rise as a result. Treat the net effect as something to measure on your own conversations, and keep in mind that dropping hides the history edit behind the mismatch without removing it.